**Troubleshooting: `terraform apply` stops on the EFS customer bucket setup**

This entry covers two preconditions in the Terraform file that builds an Amazon S3 bucket for Claude Platform's Enterprise Frontier Safeguards (EFS). Either one leaves your infrastructure unchanged when it fires.

*Symptom: "Your AWS provider is set to the region …, but the region variable is …"*

The provider and the `region` variable disagree. Point `AWS_REGION` and `region` at the region you applied in previously. On a first apply, take the region from the command in the Claude Console, and use us-east-1, Anthropic's recommendation, if you have no such command.

```bash
AWS_REGION=us-east-1 terraform apply -var "bucket_name=<bucket name>" \
  -var "organization_id=<organization id>" -var "region=us-east-1"
```

*Symptom: "organization_id or user_profile_id is not what this directory keeps from an earlier apply"*

The external ID is a string built from the Anthropic organization id and, optionally, a customer's user profile ID. The resource `terraform_data.first_external_id` records the first apply's value in Terraform state and creates nothing in AWS. The roles Anthropic assumes are named `anthropic-efs-<role_digest>-<role>`, where `role_digest` is 20 characters derived from the external ID and bucket name. Different ids would therefore rename the roles and cut off Anthropic's access. Their trust policies also demand a matching `sts:ExternalId`.

Read the kept value in the error message. The organization id comes after the first colon, and a user profile ID, when present, comes after the second. If the value is correct, rerun with those ids. Omit `user_profile_id` when no second colon appears.

For a deliberate change, pass the new values with `-var` and add `"-replace=terraform_data.first_external_id"`. This replaces the roles, so once "Test setup" has passed in the Console, Anthropic can no longer reach the bucket.